**`hook skipped` in Claude Code mods**

`hook skipped:` is the text Claude Code writes when one of a mod's hooks fails. A hook is mod code that runs on an event such as `tool.call`. The line gives the mod's name, the event and a reason:

```
first-mod: tool.call hook skipped: threw Error: boom
```

Three failures produce it: the hook threw, ran past its time limit, or returned a result of the wrong shape. Claude Code shows the line once for each event and kind of failure until the mod reloads, while the debug log records every occurrence. Fix the error that the reason names.